**Anatomy of a Claude Code Analytics API request**

This cURL command asks for one organization's Claude Code metrics for September 8, 2025:

```bash
curl "https://api.anthropic.com/v1/organizations/usage_report/claude_code?\
starting_at=2025-09-08&\
limit=20" \
  -H "anthropic-version: 2026-10-21" \
  -H "x-api-key: $ANTHROPIC_ADMIN_KEY"
```

**`starting_at=2025-09-08`.** The name can suggest the start of a range, but the parameter selects exactly one day. The API aggregates metrics daily, and the response covers only the UTC date given here in YYYY-MM-DD format. Data for September 9 needs a separate request with `starting_at=2025-09-09`.

**`limit=20`.** This optional parameter sets the number of records per page.

**`anthropic-version: 2026-10-21`.** This header carries the API version with the request.

**`x-api-key: $ANTHROPIC_ADMIN_KEY`.** The endpoint is part of the Admin API and requires Admin API credentials. Here the environment variable holds a Console Admin API key. The API also accepts an access token that has the `org:admin` scope, or a personal or service account key scoped to the organization. Such a personal or service account key acts with the permissions of the user or service account behind it. A key limited to one workspace doesn't work, and that includes workspace keys.

**Timing.** One property of the request isn't visible in the command: when it is sent. Claude Code Analytics API metrics become available with a delay of up to 1 hour, which exists for consistency. A developer who finished a session ten minutes ago may not see it in the response yet. To get a full picture of September 8, send the request at least an hour after that UTC day has ended.